**Should my exporter mark a local session as lost when the Compliance API answers the transcript request with 503 Service Unavailable?**

Look at your encryption key first. If your organization uses a customer-managed encryption key and that key cannot currently be used, requests for local session transcript content return 503 Service Unavailable. Local sessions are the ones that run on users' machines.

Session metadata is still listed during that time, so the exporter can see the session while being unable to read its transcript. Record the session as not yet exported, and check whether the key is usable. A deleted remote session looks different: it isn't listed, and the messages endpoint returns 404.